**Where to grant access when Claude gets a cloud 403 in Claude Tag**

When a cloud API refuses an action because Claude's exchanged credential isn't permitted to perform it, the grant goes on whichever identity was connected through Claude Tag's federated agent access. For Google Cloud, that is the service account if one is named, and otherwise the federated identity. For AWS, it is the role, and Claude doesn't have to sign in again for the change to apply. Ask Claude to retry once the grant is made. This resolves the 403 whose cause is a missing IAM permission.